A community choir director sends members two links to artifacts she made in Claude, both set to "Anyone with the link." The warm-up guide opens immediately for everyone, but the rehearsal sheet asks members to sign in.

The type of artifact explains the difference. Most artifacts shared with "Anyone with the link" open without a Claude account or sign-in. Docs and sheets are exceptions: they open only for people signed in to Claude, and those people can only view them. Some other artifacts show part or all of their content only after the visitor signs in.

Other sharing routes require sign-in. People sign in to Claude to open an artifact shared with them or with an organization, and one shared with everyone in an organization opens only for people signed in to that organization. Legacy artifacts, made in a chat, follow separate rules.